`time-off-skill`, listed as Time Off & Accruals in the UKG Anywhere plugin for Claude, both requests time off and answers leave questions in UKG. It can submit PTO (paid time off), vacation or sick requests, and it checks balances and the status of a request. The skill also reviews accrual history, meaning how leave was earned or used.